Spend this month and daily spend are two figures on the Settings > Usage page that a member on a usage-based Claude Enterprise seat sees in Claude on the web or Claude Desktop. They express the member's usage as it counts toward that member's spend limit. Neither figure is a billed amount, so both can differ from the organization's invoice.